**Unable to increase the spending cap on a new Claude Enterprise organization**

An Owner of a recently created Claude Enterprise organization may find that the organization-wide spending cap can be moved down but cannot be moved up or taken away. This can happen to new organizations whose plan runs through AWS Marketplace, and the cap in question is the organization spend limit. The route to more headroom is a support request, opened by selecting your name, choosing "Help," and then choosing "Get help."